An auction house's Python backend writes short lot descriptions. On Claude Opus 5 it ran with thinking disabled, kept a tight `max_tokens`, and grabbed the first piece of each reply. The developer has removed the disabling field for Claude Fable 5.2, where thinking is always on, and wants to know what else could break.

Two things need checking. First, `max_tokens` covers thinking plus response text, so a limit sized for a brief description has to be revisited. Second, `thinking` blocks come first in the content, so position zero is not reliably the answer. Select blocks by `type`:

```python
# Before
description = response.content[0].text

# After
description = "".join(
    block.text for block in response.content if block.type == "text"
)
```

If token spend is a concern on Claude Fable 5.2, a lower effort level is the control for it.